**`claude-lock.json` in the webhook-started sandbox demos**

`claude-lock.json` is the lockfile in which `ant apply` records resource IDs for the webhook-started self-hosted sandbox demos of Anthropic's claude-quickstarts repository. IDs are looked up by the file that declares each resource. This command, run in the `webhook-demo/` directory, prints the environment's `env_...` ID:

```sh
jq -r '.resources["./environments/webhook-demo.yaml"].id' claude-lock.json
```

The next step is to mint a key for that environment in the Console, under Environments -> the environment -> Keys.